Kwame, a bootcamp student, just added a small extension named `first-mod` to Claude Code. Nothing on screen has changed yet, and he keeps sending throwaway prompts hoping to trigger it and learn whether it loaded.

A quicker check exists for mods, the plugins whose event handlers run inside Claude Code. In a terminal session, he runs this at the Claude Code prompt:

```text
/plugin
```

Beneath the tabs, a dim line reports how many mods that session loaded and names them, for example:

```text
1 mod active · first-mod
```

If `first-mod` appears there, the session loaded it. If an installed mod's name is missing, the next job is finding out why. When a mod was installed or updated from the shell while the session was open, running `/reload-plugins` in that session loads it.